**Keeping old AWS or Google credentials on a host out of new sessions**

Users' SSH machines may already hold AWS or Google credentials. After Claude Desktop on third-party (3P) is updated to 20.12914.0 or later, and the configuration uses a credential kind that signs in on a Linux or macOS host, new SSH remote sessions pick up those existing credentials unchanged. An administrator who doesn't want this has two options: arrange for a launcher on that host to start Claude Code, or keep the machine out of the list of permitted hosts, which is the `sshHostAllowlist` key.